The `ncr-writeup` skill in Claude for Manufacturing normally reads on-hand inventory by location from the consolidated dataset, the single dataset joined from a plant's systems and exports. When that dataset or its `inventory` tab is missing, the skill asks where the parts are, location by location, or it reads the ERP (the plant's enterprise resource planning system) or an inventory export. Each answer is recorded as unverified until confirmed. A missing tab is never treated as zero on hand.